**Our company has a parent org with several linked orgs. Can one key read a connector that belongs to a different child org?**

Yes, with the right key. The Get Connector endpoint (`GET /v1/organizations/connectors/{connector_id}`) has an optional `organization_id` query parameter. If your key has the `read:compliance_org_data` or `read:org_audit` scope and was created for all of a parent organization's linked organizations, you can pass a child of that parent, and the call reads that child instead of the organization the key was created in. Any other key may pass only its own organization's ID; naming another organization returns a 404. Remember that `read:compliance_org_data` is accepted only while the Compliance API is enabled, and that the Connectors API is a beta for Claude Enterprise organizations only.